Kenji pays for short video ads to promote his streetwear label and cannot tell whether this week's spending did better than last week's, or whether sales moved with it.

The business-pulse skill, part of Anthropic's Small Business plugin, has an Ads section for TikTok Ads. If that connector is available, Claude pulls TikTok reporting through `report_integrated_get` and shows ad spend, results and cost per result. The figures compare the last 7 days with the prior 7. The skill places them beside the sales trend, so Kenji can read his ad numbers and his sales movement next to each other. Without TikTok Ads connected, the Ads section is left out of the report entirely.